MongoDB (Self-Managed MCP), a plugin in the Claude marketplace, has four uses according to its own listing. It is used to explore data, to manage collections, to optimize queries, and to generate reliable code with MongoDB best practices. The listing pairs these uses with a connection to any MongoDB deployment through a self-managed MongoDB MCP Server.